**Design and Claude Design [standalone] in Claude Enterprise custom roles**

Design and Claude Design [standalone] are two different capabilities in custom roles, the permission sets that Claude Enterprise organizations use to control feature access. Design, listed under Artifacts, governs creating designs with Claude Design in conversations and in the Artifacts tab. Members who lack it can still open, comment on, and use designs shared with them. Claude Design [standalone] governs access to standalone Claude Design at claude.ai/design, and it has no control over Claude Design in conversations or the Artifacts tab.